# Pull request: widen the event filter for Claude Tag credential activity

**Context.** Our Python report reads Claude Tag events from the Activity Feed, which records them while the Compliance API is on. The Claude Tag API is in beta and available to Claude Enterprise organizations only. Three events carry `updated_fields`: `ccr_agent_updated` (channel or workspace settings), `ccr_agent_proxy_profile_updated` (a Bundle), and `ccr_agent_proxy_credential_updated` (a credential). The report matched only the third for credentials, which was too narrow.

**Change**

```python
CREDENTIAL_ACTIVITY = {
    "ccr_agent_proxy_credential_created",
    "ccr_agent_proxy_credential_updated",
    "ccr_agent_proxy_credential_rotated",
    "ccr_agent_proxy_credential_deleted",
    "ccr_agent_proxy_rule_updated",
    "ccr_agent_proxy_provisioning_link_submitted",
    "ccr_agent_proxy_provisioning_link_enabled",
    "ccr_agent_proxy_provisioning_credential_rejected",
}

FIELD_NAMES = {
    "display_name": "display_name",
    "host_constraint": "allowed_hosts",
    "auth": "auth",
}
```

**Reasons**

- An edit to `path_prefixes` alone records only `ccr_agent_proxy_rule_updated`. Domain entries record that event too, so the report keeps those with an `injected_credential_id`.
- A secret replaced through the API records the updated event and keeps the credential's `id`. A secret that a person enters in claude.ai records the rotated event, and the credential gets a new `id`.
- A sign-in that replaces the secret of an `mcp_oauth` credential shows as one credential created and another deleted, so both events are needed.
- The three provisioning events come from setup links in claude.ai. In the order listed, they mark a credential's submission, approval, and rejection.

`FIELD_NAMES` maps the names in the credential event's `updated_fields` to credential fields. Only `allowed_hosts` is renamed, to `host_constraint`.

**Known limit.** If the organization uses a customer-managed encryption key or couldn't be checked for one, that list is empty. The report then prints "details unavailable".